**`items.sources.reply_mode`**

`items.sources.reply_mode` is a read-only attribute of the `anthropic_beta_claude_tag_slack_channels` data source in the Anthropic Terraform provider. It reports the settings level that a channel's `reply_mode`, the setting for how Claude takes part in the channel, comes from. When the channel stores a reply mode, the level reported is the channel. With `include_inherited=true` and no stored mode, the level is `default`.

```hcl
data "anthropic_beta_claude_tag_slack_channels" "example" {
  slack_workspace_id = "T0123ABCD"
  include_inherited  = true
}

output "reply_mode_source" {
  value = data.anthropic_beta_claude_tag_slack_channels.example.items[0].sources.reply_mode
}
```